A bucket's KMS key in Enterprise Frontier Safeguards (beta) customer-owned storage encrypts what Anthropic writes to your Amazon S3 bucket. With your own tooling, create it to match the CloudFormation template from the Claude Console's **Connect storage** dialog:

- **Location:** the bucket's AWS account and region
- **Type:** single-region and symmetric, with rotation on
- **Key policy:** copied from the template

The policy lets your account administer the key. It also allows Amazon S3 to call `kms:GenerateDataKey` for this account and this bucket, which lets S3 Inventory deliver its daily reports.